Sprouts Data Intelligence, listed in the Claude marketplace, lets users search the B2B (business-to-business) prospect database of Sprouts.ai for two kinds of records: contacts and companies. The listing names four search criteria, which are job title, industry, location and company size. It follows them with "and more", so those four are not the complete set.